**Q: I picked a mode for Claude Code already. I assume 2.1.332 forces all cloud sessions into auto mode regardless?**

No, the change applies only if no mode is set. In Claude Code 2.1.332, terminal and VS Code sessions that were moved to Sonnet 5 or Sonnet 5.5 start in auto mode when you haven't set a mode. It covers three providers: Bedrock Mantle, Google Cloud's Agent Platform and Microsoft Foundry. A session with a mode already set falls outside the condition. To stop the behavior, set `disableAutoMode` to `"disable"`.